**Worked Example: A Join That Fails Right Away**

Suppose a developer has built a macOS app on the Zoom Video SDK, and every attempt to join a session fails immediately. She turns to the Video SDK macOS preflight runbook in the partner-built Zoom plugin for Claude, found in Anthropic's knowledge-work-plugins repository.

She begins with the integration surface, the runbook's first check. Her app should be a Video SDK custom session flow for macOS rather than a Meeting SDK app, with UI and state that respond to session events instead of meeting semantics. Had she built on a wrapper platform, JS/native bridge synchronization checks would also be required.

Next she reads the runbook's decision tree. It links an immediate join failure to an invalid or expired token, or to a session field mismatch.

Both suspects lead her to the credentials check. She confirms that the SDK Key and Secret, the Video SDK app credentials, are stored server-side and that the session JWT (JSON Web Token) is generated by her backend. She also confirms that `sessionName`, `userName` and the role type are resolved before the join.

Last, she compares her code with the lifecycle order in the runbook. Initialization of the SDK client or context comes first, together with registering event listeners. Generating or fetching the session token from the backend comes second. Joining and establishing media streams is third, and handling participant, media and control events during the active session is fourth. An app that tried to join before it held a token would have the second and third steps reversed.